**Returning `thinking` blocks to Claude Fable 5.2**

`thinking` blocks are content blocks that Claude Fable 5.2 returns in Messages API responses, ahead of its text. An application should pass them back unchanged on every turn of the conversation, and that includes the empty ones. In a tool-use loop, where the application runs a tool and reports the outcome to the model, the `thinking` blocks go back together with the tool results.